**Q: I've got the claude-cookbooks research agent running under docker compose. To ask a follow-up, I assume I just post again to the same session URL and it remembers?**

That's correct. In hybrid mode (the local Docker path that runs a server), each message is a POST to `/sessions/<session_id>/messages` with a JSON `prompt`. Reusing the session ID lets the Claude Agent SDK research agent remember the earlier turn. The cookbook's example uses `demo-1`:

```bash
curl -N -X POST http://localhost:8000/sessions/demo-1/messages \
  -H 'Content-Type: application/json' \
  -d '{"prompt":"What are the latest AI agent trends?"}'

# Follow-up — the agent remembers the first turn:
curl -N -X POST http://localhost:8000/sessions/demo-1/messages \
  -H 'Content-Type: application/json' \
  -d '{"prompt":"Tell me more about the second one."}'
```

The second body contains only the new prompt, and "the second one" refers back to the first turn.